`display_name` is an optional string on the `anthropic_beta_skill` resource in the Anthropic Terraform provider. It gives the Claude skill a single-line label of at most 255 characters. When it is left out, the label defaults to the `name` in the skill's `SKILL.md` file. Changing `display_name` replaces the skill, and replacement deletes every published version.

```terraform
display_name = "House SQL style"
```